A beekeeping-supply store has Claude write a long seasonal hive manual. When a response pauses mid-paragraph, the developer's draft code copies the half-written paragraph into the next request, and afterwards glues the old fragment in front of whatever returns.

Both steps are unnecessary with Resumable Messages, a beta feature of the Claude API that uses the `resumption-2026-10-08` header. A paused response lists its unfinished part in `incomplete_content`, and its resumption token stands for that incomplete block. The client sends the token along with the complete blocks, and nothing from `incomplete_content` goes back. The API replays incomplete blocks by itself on resume.

The gluing step would also repeat text. An interrupted text block arrives whole in the later response, containing the output from before the pause followed by the new output. The store should keep that whole block and drop the fragment.